**A `/ship` title such as `Update greet.py and 1 more`**

`Update greet.py and 1 more` is the kind of fallback line that Claude Code's `/ship`, the command that opens a pull request or merge request, uses as a title or commit message. It appears when Claude can't write one from the session's conversation, for example in a session where you never discussed the change. Edit the title and description on your code host. In future, run `/ship` in the session where you made the change, or commit your work yourself beforehand on a branch other than the default branch.